A protocol writer has spotted an earlier study that looks close to the one his team is planning. He has its identification number and wants to know who was allowed to enroll, what was measured and whom to contact.

The clinical trials MCP server, which Anthropic's clinical-trial-protocol-skill in the anthropics/healthcare repository requires, has a tool for this lookup. `get_trial_details` takes a trial's `nct_id`, the identifier of one specific trial, such as "NCT04267848". It returns comprehensive details for that trial, including eligibility criteria, outcomes, study design and contact information.

The server's other tool, `search_clinical_trials`, finds trials by fields such as condition or sponsor. Because the writer already has the identifier, `get_trial_details` is the one that applies. Eligibility criteria answer his enrollment question, outcomes cover what was measured, and the contact information tells him whom to reach.